**Runbook: a long dependency upgrade driven through the Claude bash tool**

This runbook lists the command patterns to expect and approve when Claude works on a mixed Python and JavaScript repository through the bash tool (`bash_20250124`). Claude requests each command, and the application validates it against an allowlist and runs it in a persistent bash session.

**1. Survey the machine.** `df -h && free -m` reports disk space and memory. `ps aux | grep python` shows which Python processes are already running.

**2. Prepare the environment.** If a needed program sits outside the search path, `export PATH=$PATH:/new/path && echo $PATH` adds the directory and prints the result.

**3. Protect the data.** `wc -l *.csv && ls -lh *.csv` records line counts and a listing of the CSV files for later comparison. `tar -czf backup.tar.gz ./data` writes a backup archive of the data folder.

**4. Find what must change.** A pipeline such as `find . -name "*.py" | xargs grep "pattern"` locates each matching line in the Python files.

**5. Verify each round.** Use `npm install && npm run build` for the JavaScript build and `pytest && coverage report` for the Python tests. Joining steps with `&&` or a pipe lets one tool call cover several steps.

**6. Set a checkpoint.** After a round passes, run:

```bash
git status && git add . && git commit -m "message"
```

Git is useful as a checkpoint-and-recovery mechanism in long-running agent workflows, and these commits are the points to recover from if a later round goes wrong.

Log every command and its output for audit, and redact secrets from output before returning it to Claude.